**Who can see a page that Claude Code publishes**

Publishing a page from a Claude Code session does not show it to anyone else. Only you can see it until you use the page header to share it. At that point you can open it to your organization or put it behind a public link, and leaving it private is equally an option. These private-by-default pages on claude.ai are Claude Code artifacts, a feature of the Pro, Max, Ultra, Team, and Enterprise plans that has additional availability requirements.